Sometimes Claude reaches for a skill in Claude Code on requests where you don't want it. Narrowing the description in the skill's `SKILL.md` is the first remedy, because Claude matches requests against that text. If you want the skill to run only when you call it yourself, for example by typing `/skill-name`, put this line in its frontmatter instead:

```yaml
disable-model-invocation: true
```